Rolling back your local state after a conflict is usually accurate with the Claude Tag API (beta, Claude Enterprise only), because a rejected change leaves all its requested edits unmade. Before relying on that, ask what the request did. If it edited the reply mode of a channel shared across a Slack Enterprise Grid's workspaces, the new mode may be live, and a read of the channel settles it. If it was a channel setup request, the channel may now be set up. Apart from those two cases, `409` means no requested change was made.